**Q: I came across a "code-review" folder in Anthropic's claude-plugins-official repository on GitHub. What does that plugin actually do?**

The Code Review Plugin, at `plugins/code-review` in claude-plugins-official, automates the review of pull requests. It launches several specialized agents in parallel, and each one audits the changes independently from its own perspective. The issues they find then go through confidence-based scoring, which filters out false positives. According to the plugin's README, the aim is that only high-quality, actionable feedback gets posted. You run it in Claude Code with the `/code-review` command.